To see which agent produced which model call, a crossword publisher once added an attribution setting to its self-hosted Claude Managed Agents server. Now the puzzle-testing agents are moving from 0.15.0 to 0.20.0, and the developer intends to carry every old setting across.

This one has to be removed. On releases after 0.15.0, the server doesn't start if it has `inference.attribution` or the variable `CMA_INFERENCE__ATTRIBUTION`. Check the copied settings for both forms and delete whichever you find.

In releases after 0.15.0, every model call to the Claude API includes session, agent, and environment IDs. The deletion applies to any deployment upgrading from 0.15.0 or earlier that has the setting in either form.